Lena, a developer, works with an outside vendor in a shared Slack channel. Claude replies there, but it can't look at her team's code or recall earlier context. Her admin already raised the guest setting to Full access, and nothing improved.

This limit is built in. In Slack Connect channels, which a workspace shares with another company, Claude Tag answers when How should Claude work in channels with guests is Channel only or Full access, yet its access is limited under both. It has no memory, skills, repositories or workspace search there, and it inherits nothing from the workspace or the organization.

One exception exists: an access bundle attached specifically for Slack Connect channels does carry through. The admin should treat whatever Claude Tag can use in that channel as available to the vendor. For repository questions, Lena uses an internal channel with that repository granted.